EU consolidated law, supreme and constitutional court case law, and official doctrine are the categories of legal text that one Claude marketplace listing names as its coverage. That listing belongs to Legal Data Hunter, a plugin that gives Claude access to its legal database through one MCP server.